A wedding-planning app sends Claude its vendor-search and budget functions. During free chat either function is optional, but while the app drafts invitation wording, neither should fire.

The `tool_choice` parameter of the Claude Messages API controls this per request. Its default type, `auto`, leaves the decision to Claude, which suits free chat. The `none` type prevents tool calls, which suits the invitation step:

```json
{
  "tool_choice": { "type": "none" }
}
```

Two more types force a call. With `any`, Claude must call one of the provided tools. With `tool`, it must call the tool that you name. Both return a 400 error on models that don't accept forced calls: Claude Opus 5.6 and 5.5, Claude Sonnet 5.6 and 5.5, Claude Fable 5.2 and 5.1, and Claude Mythos 5.2 and 5.1. Manual extended thinking (`thinking: {"type": "enabled"}`) also rules out forcing on every model.